A join between an organization's effective settings and its Activity Feed, chat or project records in Anthropic's Compliance API finds no matches if it compares identifiers as plain strings. Those records identify the organization with an `org_`-prefixed ID, while `GET /v1/compliance/organizations/{org_uuid}/settings` returns the bare UUID. The value that does line up with the settings response is `uuid` from the organizations list. Both formats appear under one field name, `organization_id`.